Marina leads application security at a logistics company. Her team's findings live in the Conviso Platform, and she wants her AI assistant to work with those records directly, both to look things up and to make updates.

The Conviso MCP Server addresses this. It is a plugin listed in the Claude marketplace, and it exposes the Conviso Platform to MCP clients, the applications that connect to an MCP server and call its tools. It suits her goal because access runs in both directions: clients can read Conviso Platform data and write it. The listing names companies, projects, issues, assets, tickets, requirements, applications, scans, supply chain, AI-pentest and threat modeling as the data covered.

To get it, Marina opens claude.com/marketplace/plugins/conviso-mcp-server and selects "Add to Claude".